**Separate files, processes and network, but one kernel**

A Claude Code or Agent SDK agent can be placed in an environment where the filesystem it sees, the processes it sees, and the network stack it uses are all distinct from the host's view. Linux namespaces make that separation possible. What they leave in common is the kernel, which remains the one the host runs. The isolation technology with these properties is the container, with Docker as the usual example for agent deployments.